Before removing a single cell, a computational biologist wants to measure quality and mark which cells look suspect. Three functions in `qc_core.py`, part of the single-cell-rna-qc skill in Anthropic's Bio-Research plugin, handle this:

```python
calculate_qc_metrics(adata, mt_pattern, ribo_pattern, hb_pattern, inplace=True)
detect_outliers_mad(adata, metric, n_mads, verbose=True)
apply_hard_threshold(adata, metric, threshold, operator='>', verbose=True)
```

In these signatures, `adata` is the AnnData object that holds the dataset. `calculate_qc_metrics` calculates the quality control metrics and annotates that object. `detect_outliers_mad` performs MAD-based outlier detection on a chosen metric, and `apply_hard_threshold` applies a hard cutoff to a metric instead. Each of those two returns a boolean mask, a set of true or false flags. Removing cells is a separate step, done by passing a mask to `filter_cells`, so he can examine what was flagged first.